Endpoint replacement is the way to give a Claude Managed Agents (beta) webhook receiver a new URL. Add a new endpoint with the new URL and the same event types as before, then delete the old endpoint. Don't point the old URL at the new one with a redirect, because Anthropic never follows redirects and a `3xx` disables the endpoint immediately. The new endpoint comes with a signing secret of its own, so change the `ANTHROPIC_WEBHOOK_SIGNING_KEY` environment variable to the new `whsec_` value.